**How "Yes (qualified)" differs from "Yes"**

The rating "Yes (qualified)" tells a Claude API customer two things about a feature. First, neither the customer's prompts nor Claude's outputs are stored. Second, a bounded technical artifact is retained briefly because the feature needs it to function. The Details column of the feature eligibility table names the artifact. A plain "Yes", by comparison, means full eligibility under the arrangement being rated: legacy zero data retention, Enterprise Frontier Safeguards ZDR (beta) or HIPAA readiness.